Confirming that a chat ID is genuine is the first move after Anthropic's Compliance API replies with 404 `Chat conversation not found: 'claude_chat_...'`. If recent activity vouches for the ID and the read still fails, two explanations remain: a hard delete (by a Compliance API call or by retention-policy expiry), or ownership by an organization beyond the key's scope. The activities to look for in the Activity Feed are `claude_chat_viewed` and `claude_chat_created`.